Two years will pass before a postdoc can prove that the cell type he suspects is real, and everything else in his plan depends on it. He asks whether he can learn something sooner.

The risk assessment skill in Anthropic's Bio-Research plugin has a mitigation strategy for this, called "Move High-Risk Tests Earlier". Its guiding question is: "Can a quicker, cruder test be designed that answers most of what's needed?" The skill's example matches his case. Instead of waiting 2 years to validate that a new cell type exists, he can consider three routes:

- using existing markers as a proxy
- testing in a simpler model system first
- using computational predictions to increase confidence

Timing is the reason. The skill calls a project problematic when a high-risk assumption won't read out for more than 2 years, and it counts a highest-risk assumption testable in under 6 months as a green light.